`CMA_EGRESS__ALLOWED_HOSTNAMES` holds the hosts that the egress gateway (`cma-egress`, the proxy between sandboxes and the internet) connects to on the Docker Compose stack of self-hosted Claude Managed Agents. It goes in the `.env` file beside `docker-compose.yml`, with commas between the hosts:

```bash
echo 'CMA_EGRESS__ALLOWED_HOSTNAMES=api.github.com' >> .env
```

The server's other `egress` settings come from the gateway's Compose file, `docker-compose.egress.yml`. For that reason, `compose.config.yaml` shouldn't get an `egress` section.